**`provider_config` with `type: "aws"`**

A `provider_config` whose `type` is `"aws"` tells the Claude API's Create External Storage method (beta, header `anthropic-beta: efs-2026-10-01`) to register an Amazon S3 bucket. It has three more fields. `account_id` is the 12-digit ID of the AWS account that owns the bucket, `bucket_name` is the bucket's name, and `region` is the bucket's AWS region. If Anthropic can't use buckets in that region, activating the storage fails.

```json
{
  "provider_config": {
    "type": "aws",
    "account_id": "111122223333",
    "bucket_name": "acme-safety-retention",
    "region": "us-east-1"
  }
}
```